Wholesale orders at a bakery go through an agent built with the Claude Agent SDK on Claude Opus 5.5. The SDK keeps the conversation history, so the developer considers history problems solved. His code, however, writes the current flour stock into the system prompt that it hands to the SDK, and the number shifts during a conversation.

Claude Opus 5.5 has preserved thinking, so requests that send thinking blocks back get a prefix check. The check fails if `system`, `tools`, or an earlier message changed after Claude produced a block. Letting the Claude Agent SDK manage history means nothing to change only while the system prompt given to the SDK stays the same. A shifting stock figure breaks that condition.

He should hold the system prompt constant for the conversation and state the latest stock figure in the newest turn.